**Q: Does the basic custom-tool streaming loop for Claude Managed Agents in Python cover MCP tools and the built-in ones as well? I figured a tool is a tool.**

No. The simple streaming loop, which iterates over `client.beta.sessions.events.stream(session.id)` in the beta API, has a tool case only for this event:

```python
case "agent.custom_tool_use":
```

Calls to built-in tools and MCP tools are separate event types, `agent.tool_use` and `agent.mcp_tool_use`, so that case never matches them. To cover them, add an `ask` branch for those tools, meaning code that answers a call paused for approval. This matters under the `auto` permission policy, where a call can pause for your decision. When nobody is watching the run, answer `deny`, and never answer `allow` to every paused call.